# State trace: what exists after each click when creating a Linked billing app

Creating an OAuth app for Linked billing (beta; customers pay for Claude usage through their own Claude organization) is a short sequence in the Claude Console. This trace follows an admin registering a recipe-planning product.

**After Create.** The admin clicked **Create** on the OAuth apps page, platform.claude.com/customers/oauth-apps, and now enters the app's details.

**After the two fields.** The name is "Pantry Planner for Claude". Customers read it when approving, so the product comes first. A name starting with "Claude", "Anthropic", or a look-alike isn't permitted, nor is "official" next to either word. The redirect URI is the product address that receives the browser after approval, and it must obey the redirect URI rules.

**After Continue.** Before clicking, the admin confirmed **Bill and link to organizations** under **What the app can do**, which supplies the `billing:attribution` scope for billing customers, and selected **I accept Linked Billing Terms on behalf of** the organization. A dialog box now asks for client authentication.

**After the first Skip for now.** The **API authentication** screen appears.

**After the second Skip for now.** The Console creates the app, with the settings of both skipped screens still to fill in.

At this point the app looks like this:

- A public client ID, prefixed `clid_` and tied to the redirect URI, can be copied from the top of the app's page.
- The page warns about what to set up next until the skipped settings are completed.
- Customers would see the app's initials, because no logo has been uploaded.
- The app is in testing, so linking is limited to its **Test users** list until it is live.